**Q: I'm replaying test traffic through the Claude API with `drop_block` on. Do I just add up the `input_transformations` entries to see how bad things are?**

No. Count new dropped thinking blocks per conversation. On models with preserved thinking, such as Claude Fable 5.1, each `thinking` block's `signature` records the system prompt, tools and messages that preceded it, and the API requires a match when the block comes back. In `drop_block` mode, a mismatched block is dropped and reported in the response's `input_transformations`. A block that fails once fails again on every later request that replays it, so summing entries counts one lost block many times. Record each block the first time it is dropped within its conversation and ignore the repeats.